**Is Claude's web search tool eligible for Zero Data Retention in every version?**

*I'd understood web search to be ZDR-eligible, full stop. Does that still hold for the newer tool versions?*

Only with conditions. The web search tool is eligible for Zero Data Retention (ZDR), and restrictions apply to Covered Models. However, `web_search_20260209` and later versions are by default not eligible for Legacy ZDR, EFS ZDR or HIPAA readiness. The cause is dynamic filtering, which these versions use by default: Claude runs code over the search results before they reach its context window. You can disable that filtering by making Claude call the tool directly:

```json
{"type": "web_search_20260318", "name": "web_search", "allowed_callers": ["direct"]}
```

The basic version, `web_search_20250305`, has no dynamic filtering.